Every outbound request from a container port's internal tools passes through a proxy that permits traffic by URL and HTTP method. An engineer adding a rule for single Claude Enterprise teams wonders whether viewing, retitling and erasing one use three separate URLs.

They share one. In the Claude Enterprise Admin API these teams are groups, and the method picks the action:

```
GET    /v1/organizations/rbac_groups/{rbac_group_id}   read the group
POST   /v1/organizations/rbac_groups/{rbac_group_id}   rename the group
DELETE /v1/organizations/rbac_groups/{rbac_group_id}   delete the group
```

A view-only tool therefore gets a `GET` rule and a key with `read:rbac_groups`, while `POST` and `DELETE` need `write:rbac_groups`. Letting those two methods through the proxy does not make every group editable. A group provisioned by an identity provider has `source_type: "scim"` and supports only the read, so renaming or deleting it returns 400.